A personal Claude Code setup should be something a reader can run, or at the least reproduce, from its folder alone. That expectation applies to entries in the GitHub repository anthropics/claude-code-playground, where each person or workflow gets a separate folder, for example `workflows/<name>/`, written according to `_template/README.md`. The directory organized this way is `claude-code/workflows/`.